Without any documentation or training, users discovered 27 distinct capabilities simply by talking to Claude, and 48% of their activity was something other than querying existing data, such as flagging risks, updating rows or creating new sheets. Smartsheet reported both figures for the Smartsheet MCP Connector, its integration for managing Smartsheet work from a Claude conversation. The 48% share was the signal that stood out to the team, and Smartsheet's SVP of AI & Data Platform, Drew Garner, called it "execution" rather than chat.